**Inherited a system prompt containing "hold all findings for the final response." Nobody remembers why it's there. Keep it for Claude Fable 5.1?**

Take it out if you want users to see progress. Lines like that have a history: some earlier Claude models gave frequent updates while working, and developers added such instructions in response. Claude Fable 5.1 already writes fewer user-facing updates during long tool-calling turns than Claude Fable 5 does, and an instruction of this kind suppresses narration. Read the rest of the prompt for other lines with the same effect and remove those as well. Do the deletion before you add any new instruction asking for updates, then see whether you still want more.